**Letting an agent search, fetch and run code**

Some agent abilities on the Claude Platform don't have to come from the developer's own code. An agent that needs to search the web, execute code or fetch from the web can use tools that Anthropic provides and runs on its own infrastructure. These are Anthropic's built-in tools, and the three named for those needs are web search, code execution and web fetch.